**Q: With several agents reviewing, I assume `/code-review --comment` still posts each problem just once. Is that how it's set up?**

That's right. The `/code-review` command in the code-review plugin (anthropics/claude-plugins-official) says: "Only post ONE comment per unique issue. Do not post duplicate comments." When `--comment` is given and issues were found, Claude first creates a list of all the comments it plans to leave. That list is only for Claude, to make sure it is comfortable with the comments, and is not posted anywhere. It then posts inline comments through the MCP tool `mcp__github_inline_comment__create_inline_comment` with `confirmed: true`. Each inline comment must cite and link the issue. A comment that refers to a CLAUDE.md guideline file, for example, includes a link to that file.